Claude Fable 5.1 and Claude Fable 5 can use Resumable Messages on every AWS option. The feature is a Messages API beta that lets a long response pause and continue in a later request with a resumption token. Both models are listed on Claude Platform on AWS, on Amazon Bedrock (not in AWS GovCloud), and on Amazon Bedrock (bedrock-runtime), where the beta runs through InvokeModel only, not Converse, and is likewise absent from GovCloud.